`network.allowLocalBinding` decides what sandboxed code can reach, so the README of Anthropic Sandbox Runtime (srt) restricts where it should come from on Windows (alpha). An application embedding the library should take the setting, and decide whether to install with `--allow-loopback`, only from a source that the machine's user or administrator controls, never from a project's own files. The library cannot tell where its configuration came from, which makes this the embedder's duty.